`shared/replies.md` in the Claude for Manufacturing plugin holds reply rules that every skill in the plugin follows. One of them, headed "Who said yes is asked, never inferred", covers four kinds of record: an approval, a decision, a confirmed rate and a selection record. Each carries the name the person gave. The rule names five places the name is never taken from: the session account, an email address, git config, the operating-system user and a file's metadata.